**Q: I've been to plenty of tech meetups, and I assume Claude Community Events are all the same standard meetup. Am I wrong?**

Yes, the formats vary. The events listed on Anthropic's Claude Community page, all hosted by Claude Community Ambassadors, included two Claude Meetups, in Kagoshima and Sendai, but the rest took other forms. Barcelona had a Claude Coworking Day and a "Claude & Coffee (Women in Tech) / Holiday Edition." Bhopal had a Claude Workshop called "Claude AI for Creators and Filmmakers," and Fukuoka had a Claude Demo Night. Bangalore's event was "Claude for Everyone," while Halifax had a workshop titled "Make More Time To Be Human Using Claude."